Before letting her team rely on a tool to review the companies their fund owns, an operating partner wants to see the order in which it works.

The portfolio-monitoring skill in Anthropic's anthropics/financial-services repository lays out a four-step workflow:

1. Ingest the financial package: accept the file, extract key financials and identify the reporting period.
2. KPI extraction and variance analysis: track key performance indicators, several of them against budget.
3. Flag and summarize: mark results Green, Yellow or Red and write a concise summary.
4. Trend analysis: chart key metrics over time, identify trends and compare with the underwriting case.

The fourth step applies if multiple periods are provided. An analyst on her team who submits several months of packages therefore gives the skill what it needs for all four steps.